Beatriz can see her form-filling instructions listed in Claude Code, but she doesn't yet know whether the files behind the listing are sound. She'd like to load them on demand instead of hinting at them in a prompt and hoping.

Claude Code lets her load a skill from an MCP server with a slash command made of the server name and the skill name. For a server added as `docs`, the pattern is `/docs:<skill>`, so her skill named `pdf` loads with this at the prompt:

```
/docs:pdf
```

If a check fails, it names the size, the checksum, or the header. The checksum is the `digest` value in the skill's `skills/list` entry, and the header is the frontmatter, which must have the same fields and values in the entry as in `SKILL.md`. Skills from a directly added server require Claude Code v2.1.331 or later.